Fixing a runner, grader or case set only after a reviewer complains is too late; in a new eval for a Claude API application, all three should be sound from the moment they are produced. An eval received from someone else calls for a different order of work, in which it is verified first and built upon afterward. One list supplies the standard in both situations, as a build requirement in the first and a verification pass in the second: the eval health checklist.